Customers of a regional insurance brokerage say that calls to two branches sound choppy. The support analyst wants to pull call history, quality data and recordings from every branch, each of which is a Zoom sub account.

One classic Zoom OAuth scope, `phone:master`, reaches all of this; it is the permission to view and manage all sub accounts' Zoom Phone information. The Zoom plugin for Claude, in anthropics/knowledge-work-plugins, carries a scopes reference that associates it with "List call logs", "Get account's call logs" and "Get call log details" for history, and "Get call QoS" for call quality.

To review the conversations themselves, the analyst has "Get call recordings", "Get user's recordings" and "Download a phone recording transcript". The scope also covers "Sync user's call logs" and operations that change data, including "Delete a user's call log" and "Update Voicemail Read Status".